**Forked subagents, `/subtask`, and `/fork` in Claude Code**

A forked subagent inherits your full conversation context instead of starting fresh. It is a way to spawn a subagent in Claude Code, not a separate surface. Start one with:

```
/subtask
```

Claude also spawns one itself where fork mode is on. A different command copies the whole session into a new background session that runs alongside the original:

```
/fork
```

One exception applies. With agent view (the research-preview screen for background sessions) turned off, `/fork` is the forked-subagent command and `/subtask` isn't available.